**How to make a first run on Claude Managed Agents**

Claude Managed Agents is Anthropic's hosted agent harness. These steps cover the path from choosing a client to seeing a finished run.

1. **Pick a surface.** One option is the `ant` CLI, available as a release binary, through `go install`, or with Homebrew:

   ```bash
   brew install anthropics/tap/ant
   ```

   The other option is curl or an SDK. SDKs exist for Python, TypeScript, Java, Go, C#, Ruby and PHP.

2. **Set the base URL and headers.** The API base is `https://api.anthropic.com/v1`, and many examples also append `?beta=true` to the URL. Managed Agents is in beta and enabled by default for all API accounts, so a raw curl call passes a beta header along with the version header:

   ```bash
   -H "anthropic-version: 2023-06-01"
   -H "anthropic-beta: managed-agents-2026-04-01"
   ```

   An SDK sets the beta header without any action from you. For the `/v1/memory_stores…` endpoints, the docs now use `agent-memory-2026-07-22` in its place. Never send both values on one call, since the result is a 400.

3. **Create three resources in order.** First comes the agent, the versioned configuration. Next is the environment, where sessions run. Last is the session, one running instance of the agent.

4. **Start the work.** Send a user event, or define an outcome.

5. **Wait for the finish.** The agent provisions a sandbox, runs its loop, executes tools and streams events. The event `session.status_idle` signals that it is done.

If you would like to be walked through setup, open Claude Code and run the guided helper:

```
/claude-api managed-agents-onboard
```